Home from a hiking trip, a teacher is finished with the trail-conditions tile Claude made for her iPhone. It uses her location and an outside website, and she wants it to stop using both.

The tile is a custom widget in Claude for iOS, a beta feature on the Pro, Max, and Ultra plans. To take back a widget's access to websites or to her location, she deletes the widget. This differs from connected apps and Claude itself, where access is taken back by opening the widget in Artifacts and turning off a switch under "Permissions."

There is a second option for location alone. Turning off location for Claude in her iOS Settings stops new location readings. For the website access, deleting the widget is the step to take.